**Has Anthropic already validated the file in `content.data`, or can a broken document crash my Inference hooks scanner?**

Anthropic hasn't checked it. When a file frame's `content.type` is `base64`, `content.data` is the whole file exactly as the upload route received it, encoded as padded base64 per RFC 4648 section 4. Those bytes are whatever the caller sent, so they can be malformed or deliberately built to harm a parser. In Python, decoding looks like this, where `frame` is the parsed request body:

```python
import base64

content = frame["file"]["content"]
if content["type"] == "base64":
    raw = base64.b64decode(content["data"])  # untrusted bytes
```

Treat `raw` as hostile input. File frames reach your AI security server through file checks, a beta feature of Inference hooks for Claude Enterprise organizations.